The event `claude_plugin_created` marks a new plugin on a Claude Enterprise organization's Compliance API Activity Feed. It is emitted when the plugin comes from an upload, through the Plugins API or in claude.ai, or from an accepted request to publish. Its companion, `claude_plugin_version_created`, is emitted when a version is stored. Git synchronization behaves differently: a plugin created that way emits only `claude_plugin_version_created`, and versions stored by a Git synchronization are attributed to a `system_actor`.